A junior associate has just finished summarizing a deposition and asked whether anyone has shared a tool for that kind of work. Supposing a good one exists, she wants to know what she will be shown and how to try it.

On a strong match, the related-skills-surfacer skill, from the legal-builder-hub plugin in Anthropic's claude-for-legal repository, outputs a short message in this form:

```
💡 The community has a skill for this: **[name]** from [registry] — "[description]". `/legal-builder-hub:skill-installer [name]` to try it.
```

The message gives three details: the community skill's name, the registry it comes from, and its description in quotation marks. It then points to the command for trying it. The surfacer installs nothing itself, so if she is interested she runs `/legal-builder-hub:skill-installer` followed by the skill's name.